Marta catalogs secondhand books for an online shop. She sends thousands of seller descriptions to Claude and extracts title, author and condition from the free-text replies with regular expressions that keep failing. She has no function for Claude to call, so she assumed tools were irrelevant to her.

In the beta Message Batches API on Claude Platform (`POST /v1/messages/batches`), the `tools` parameter of each request's `params` serves two purposes. One is workflows that run client-side tools and functions. The other, more general one is any case where the developer wants the model to produce a particular JSON structure of output. Marta can define a tool with a `name`, a `description` and an `input_schema` listing her three fields. The `input_schema` is the JSON schema for the `input` that appears in `tool_use` content blocks, so she can read the fields from that `input`; returning a `tool_result` is optional.